**I'm new to Zoom apps and I'm wiring up Zoom Phone. Which two credentials can't I skip, and where do I copy them from?**

You need `ZOOM_CLIENT_ID` and `ZOOM_CLIENT_SECRET`. The Zoom Phone environment variable reference in the partner-built Zoom plugin for Claude marks both as required. The client ID is your OAuth app's identity for the Phone APIs, and the client secret is used for the OAuth token exchange. Both values are in the same place: open Zoom Marketplace, go to your General OAuth app, and look under App Credentials. The reference also says to keep OAuth secrets server-side only, which applies to the client secret.